`Attachments` is the Claude Code keybinding context for image attachment navigation in select dialogs. It offers four actions. `attachments:next` (default Right) and `attachments:previous` (default Left) move between attachments. `attachments:remove`, bound to Backspace and Delete, removes the selected attachment. `attachments:exit`, bound to Down and Escape, exits attachment navigation. An `Attachments` block in `~/.claude/keybindings.json` changes any of these keys.